Repository Git hooks stopped running for the Git operations that Claude Desktop performs for the user in Code, as of v2.42304.0 (2026-10-15). The operations affected are the commit and stash around a branch switch, the in-folder branch switch, and the push behind "Continue in cloud". Git LFS objects must be pushed from a terminal before continuing in the cloud.